**Q: I just added Prettier and ESLint to a TypeScript repo. If I ask the claude-code-setup plugin what hooks to use, what will it suggest running after Claude edits a file?**

The plugin's claude-automation-recommender skill, in anthropics/claude-plugins-official, matches codebase signals to PostToolUse hooks, which are automatic actions that follow a tool call such as an edit. A configured Prettier maps to auto-format on edit. A configured ESLint or Ruff maps to auto-lint on edit. A TypeScript project maps to type-check on edit, and an existing tests directory maps to running the related tests. Your repo matches at least the first three signals, but a general report is limited to 1-2 hooks. Asking specifically about hooks gets 3-5 recommendations.